**Limiting Claude to one desktop action per turn**

*My agent loop runs one click or keypress, then calls the Claude API again. But I'm getting several computer actions back in a single response. Can I make it send one at a time?*

Yes. Set `disable_parallel_tool_use` to `true` in the request's `tool_choice`. With that in place, Claude returns at most one member `tool_use` block per turn from the `computer_toolset_20260801` toolset. A member is one of the toolset's individual actions, such as `left_click`, `type` or `screenshot`.

What you were seeing is a batch action: computer use calls often arrive as several `tool_use` blocks in one turn. The setting exists for loops like yours that can run only one action for each round trip. It lives in `tool_choice` and is not one of the toolset entry's parameters.